**We route Claude Code v2.1.265 through our own LLM proxy with custom headers. It says "Not signed in to the Cloud gateway — run /login." We have no admin policy anywhere. Do I need to rework the proxy config?**

Leave your configuration as it is and update Claude Code to v2.1.266 or later. Version 2.1.265 had a regression that displayed `Not signed in to the Cloud gateway — run /login.` in some LLM-gateway and proxy configurations, even on machines with no administrator requirement. The affected setups authenticated with an API key, an `apiKeyHelper` setting, or custom headers.

Outside that regression, the message means an administrator's managed settings require the Claude apps gateway sign-in and the session has none, which `/login` resolves.